A nurse supervisor sits through monthly reviews where only the data staff can follow the spreadsheets, and she wants her clinicians to join the discussion. The International Rescue Committee (IRC) saw that change in its Burkina Faso pilot, where dashboards built with Claude presented frontline health data visually.

According to Kristy Crabtree, the IRC's global lead of technology for programs, the quality of the visualizations made it easier for non-measurement staff, such as health professionals, to engage with the information than when it came as a pivot table in a spreadsheet. The teams could also adjust and adapt the visualizations over time. Crabtree told Anthropic that this let them have better discussions about the data than they had ever had before.